Version deletion in the current Claude Skills API has one exception: an Agent Skill's only version cannot be removed. With no `skills-2025-10-02` beta header on the request, the attempt returns a 400 error. You have two ways forward. Upload a replacement version and then delete the old one, or delete the Skill itself, which also deletes all its versions. The `skills-2025-10-02` beta permits the deletion, and the result is a Skill with no versions.